Migrated code that starts receiving 400 errors often still carries a setting meant for another model. Check whether the request turns thinking off with `thinking: {type: "disabled"}` or sets a manual budget with `thinking: {type: "enabled", budget_tokens: N}`. Next, look for an assistant message that the code filled in ahead of time (prefill), and for a tool choice of `{type: "any"}` or `{type: "tool", name: "..."}`. Finally, delete `temperature`, `top_p`, and `top_k`, since some of their values fail too. These are likely causes on Claude Fable 5.2 (`claude-fable-5-2`) and Claude Mythos 5.2 (`claude-mythos-5-2`).